A warehouse-robotics team has a failed call from Claude to its fleet-status server. They run one install on Kubernetes and another on a Docker host, and want to rule out the link to Anthropic first.

That link, the tunnel client's connection, is the first point to check when a Claude Enterprise MCP tunnel request fails. On Helm, confirm that each pod is Ready, because readiness takes at least one connection. With the name `mcp-tunnel`, look for `2/2`:

```bash
kubectl -n mcp-tunnel get pods -l app.kubernetes.io/component=gateway
```

On Docker Compose, run the `doctor` command from the troubleshooting case "The tunnel client never connects" and follow the case for its result. Do so even when it passes. These steps apply to research preview tunnels in claude.ai only on release 3.0.0 or later.